Zero dropped blocks is the desired outcome of a Claude API preserved-thinking test in `drop_block` mode, where thinking blocks that no longer match their conversation are discarded. The zero is valid under one condition: the test slice, the sample of conversations replayed, must replay thinking on most turns. On any other slice, the same zero signals a broken measurement.